Shared request builders that always fill in sampling settings are worth auditing before you leave Claude Sonnet 4.6, Sonnet 4.5, Sonnet 4 or Haiku 4.5 for Claude Sonnet 5.6. The new model answers with a 400 error whenever such a field is in the body, default value or not. API versions earlier than `2026-10-21` are more lenient and fail only on a non-default value or on the pair `temperature` plus `top_p`. Steer the model with your prompt, and delete the three fields: `temperature`, `top_p` and `top_k`.